**Template: the opening of a preserved-thinking migration report, filled in**

Preserved thinking, on models such as Claude Sonnet 5.5, ties each replayed `thinking` block to the exact conversation before it. A "prefix break" is an edit to that earlier conversation that invalidates later blocks. Below is how one team opened its report for a support bot and a nightly research agent, both on Claude Sonnet 5.5.

> **Traffic classes.** Two: the support chat and the nightly agent. They use one key but build requests with different code, so every number and every fix below is reported twice, once per class.
>
> **Baseline, taken before any fix.** For each class, on a fixed test slice: (a) the share of conversations with one or more prefix breaks, and (b) the turn at which each broken conversation first breaks. Status: pending measurement.
>
> **Quality bar. NO EVAL EXISTS for either class.** Work continues regardless. The count of dropped thinking blocks is itself a measurement, and any fix that removes an edit to history is safe to propose now.
>
> **Fixes needing an eval first.** Only three kinds: replacing the compaction scheme, deliberately dropping thinking at a boundary, and changing what Claude is told or trusts. We will build a minimal eval for those. A safety fix will not wait for it.

The reasoning behind the last two entries is that most fixes in this migration change how history is carried between requests, not what the model reads, so they preserve behavior by construction. The three named kinds can change Claude's output. The missing eval is stated prominently so that reviewers know which later changes remain unvalidated.